An agent testing an inventory API for a bike shop fails at the first database call: nothing answers the connection. The developer concludes that no database exists and starts provisioning an external one for tests. In a Claude Managed Agents (beta) cloud sandbox, the software is already there. PostgreSQL 16 is installed with its server and the `psql` client, and Redis 7 is installed with its server and `redis-cli`. Neither server is running by default, which explains the symptom. The agent's instructions should include starting the needed server before the tests run.

For small scratch data, SQLite is another option. It is available through language bindings, such as Python's `sqlite3` module:

```python
import sqlite3
```

All of this describes `cloud` environments, not self-hosted sandboxes.